**What does the tool search result block look like, and can I strip it from history to keep things tidy?**

Leave it in. When Claude uses the Claude API's server-side tool search tool, the matches arrive in a `tool_search_tool_result` block:

```json
{
  "type": "tool_search_tool_result",
  "tool_use_id": "srvtoolu_01ABC123",
  "content": {
    "type": "tool_search_tool_search_result",
    "tool_references": [{"type": "tool_reference", "tool_name": "get_weather"}]
  }
}
```

Its `tool_use_id` equals the `srvtoolu_...` ID of the `server_tool_use` block holding Claude's search call. The `content` is a nested object of type `tool_search_tool_search_result`, whose `tool_references` array points to the discovered tools. Keep the block in your message history exactly as received, and pass it back unchanged on the next request.